**How do I get a data file into the code execution container?**

Claude API, code execution tool is already in my `tools` list. What are the steps to hand it a file?

**Answer:** There are two steps, because the container where Claude runs its Python is on Anthropic's side and doesn't yet have your local files.

1. Upload the file with the Files API. The upload gives you back a file ID.
2. Put that file ID in your message, inside a `container_upload` block.

Uploading is only the first half, since the `container_upload` block is what places the file ID in your message. Once you send the message, the file is loaded onto the container, where Claude's code can open it. Each additional file gets its own upload and its own ID.